**Must I drop `openid-client` v5 to support Claude sign-in?**

*I believed `openid-client` v5 was a dead end for us because it rejected the ES256 ID tokens from Sign in with Claude. Time to migrate?*

You can keep it, because one metadata field handles ES256. Add this entry to the client's metadata in your JavaScript code:

```js
id_token_signed_response_alg: "ES256",
```

After that, `openid-client` v5 accepts ID tokens signed with ES256, the algorithm that Anthropic uses for a Sign in with Claude app until the app is switched to RS256 in the Claude Console. The field sets the algorithm that your client accepts and leaves Anthropic's signing unchanged. Sign in with Claude is a beta, so its parameters and behavior can change.